A developer at a design studio wants to connect to her team's online Zoom boards and needs to know which addresses the sign-in and ID guidance applies to. The answer is in the Zoom plugin, a partner-built Claude plugin for planning, building and debugging Zoom integrations, kept in the anthropics/knowledge-work-plugins GitHub repository. Its reference titled "Authentication and Identifiers — Whiteboard MCP" covers two endpoints of Zoom's Whiteboard MCP server:

```text
https://mcp-us.zoom.us/mcp/whiteboard/streamable
https://mcp-us.zoom.us/mcp/whiteboard/sse
```

The file is at `partner-built/zoom-plugin/skills/zoom-mcp/whiteboard/references/authentication-and-identifiers.md`. For those two URLs it describes how user OAuth and Server-to-Server OAuth behave, which part of a whiteboard link is the `whiteboard_id`, and what shape of response the `get_a_whiteboard` tool returned.